**Viewing spend and active members for the unified experience**

An admin who wants spend figures for the new unified Claude experience on a Claude Team plan needs usage credits to be on, since the analytics dashboard shows no spend charts otherwise. With credits on, Total spend gives the merged chat and Cowork experience a separate line, and Spend by model lets the admin select it. The Active members chart offers the same selection. In each chart the name to look for is "Chat and Cowork unified".